**Custom system prompts for agents with their own identity**

A custom system prompt in the Claude Agent SDK gives an agent its own name, scope and persona. It is needed whenever the agent shouldn't present itself as Claude Code, as with a support bot, a data-analysis assistant or any domain-specific agent. The `claude_code` preset, being the Claude Code CLI's prompt, is not the fit for these products. Because the SDK sends only the custom text, the developer also writes in the tool guidance and safety instructions the agent still needs.